A museum's audio-guide pilot has ended, and Henrik, who looks after its Claude Console organization, wants the remaining balance to run down without any further automatic charges to the museum's card. Months ago, he had set the account to refill itself whenever it got low.

That setting is auto-reload, which purchases additional credits automatically when the balance falls below a threshold. To switch it off, Henrik opens the Billing page in the Claude Console and finds the Credit balance section. He clicks "Manage auto-reload," the label that the button carries while the feature is on, then clicks "Turn off," and confirms by clicking "Turn off" a second time. If the prepaid credits later run out, the organization can no longer call the Claude API or use the playground until it adds more.